One stuck command can hold up every later one, because all of Claude's commands run in the same long-lived shell. Recovery has two parts. First the shell is killed along with each process it launched, so that nothing from the stuck command stays running. Then the session is restarted, and it begins clean, without the old working directory or environment variables. What triggers this sequence is a command timeout, which any complete implementation of the bash tool on the Claude API has to include.